# Token lifetime arithmetic for self-hosted Claude Managed Agents gateways

A self-hosted Claude Managed Agents server with `inference.provider: gateway` and `inference.credentials.supplier: oauth_exchange` caches short-lived tokens for its model gateway. It calls the HTTP callback at `inference.credentials.assertion.url` to get a signed assertion. When the optional `inference.credentials.exchange` group is configured, it then swaps the assertion for a token at an OAuth token endpoint. When the group is absent, the callback's output goes to the gateway. The calculations below assume an exchange.

Two settings determine how long a token stays in use:

- `inference.credentials.exchange.expiry` selects the lifetime. The default, `expires_in`, is the sooner of the response's `expires_in` and the token's `exp` claim. `jwt_exp` is the `exp` claim by itself.
- `inference.credentials.renew_before`, `90s` by default, is the margin before expiry at which the server stops using the cached token and gets another for the next model call. A token valid for less than this margin is refused.

| Response `expires_in` | `exp` claim is this far away | `expiry` | Lifetime | Result with `renew_before` at `90s` |
| --- | --- | --- | --- | --- |
| 900 s | 900 s | `expires_in` | 900 s | Used for 810 s |
| 900 s | 400 s | `expires_in` | 400 s | Used for 310 s |
| 300 s | 600 s | `expires_in` | 300 s | Used for 210 s |
| 300 s | 600 s | `jwt_exp` | 600 s | Used for 510 s |
| 75 s | 75 s | either | 75 s | Refused |

Rows three and four describe the same token and differ only in the `expiry` value. In the last row, neither `expiry` value helps. Either the issuer lengthens its tokens, or `renew_before` drops below 75 seconds. At `30s`, that token would be used for 45 seconds.